"I listed two helpers, so who is this third one?" The developer of a greeting-card generator gave her lead agent a verse writer and a layout checker, then found a thread from a helper that she never created.

The third helper is an inline agent, an unsaved agent defined at the moment work is handed out. In Claude Managed Agents (beta), with the `multiagent_20261001` type, inline agents are on by default, so listing subagents doesn't stop the lead from defining more.

Two settings control them. `subagents.inline_agents` determines whether the session's agent can define an inline agent when it delegates. `workflows.inline_agents` determines whether a workflow, a program that runs many agents in the background, can define inline agents; the workflow writes a system prompt for each. Setting either to `{"type": "disabled"}` turns it off, provided that setting lists at least one predefined agent. Amazon Bedrock doesn't offer this `multiagent` type.